# Reloading without a restart: how a renewed certificate reaches the MCP tunnel proxy

The proxy in a Claude Enterprise MCP tunnel can load a new server certificate while it keeps running. For teams that issue their own certificates, this holds both for a renewal ahead of the expiry date and for a certificate reissued to add a hostname, since the two cases share one procedure.

The new files have to arrive where the proxy sees them. On Helm, that place is the `tunnel-tls` Secret named by `serverCertSecret`. One `kubectl` command renders a Secret from the new files as a client-side dry run, and a second patches the existing Secret with that YAML. Run the pipeline in the directory that holds the checked `tls.crt` and `tls.key`:

```bash
kubectl -n mcp-tunnel create secret generic tunnel-tls \
  --from-file=tls.crt --from-file=tls.key --dry-run=client -o yaml |
  kubectl -n mcp-tunnel patch secret tunnel-tls --patch-file /dev/stdin
```

Success is logged by `mcp-proxy` as `TLS certificate reloaded`. When that line is absent, the log distinguishes a rejected reload from one that was never attempted.

A rejected reload leaves `reload cert failed` with no reload after it. The proxy goes on serving the old certificate, and the remedy is to correct the files.

A log with no failure at all has two explanations. On Docker Compose, if the files were replaced with `mv` or `install`, create both containers again, and they start with the new files. In every other case the proxy didn't see the files, so verify that they were written to this install.